Adding up Claude Tag (Claude in Slack) usage by Slack member can give less than the Claude Tag total, because some usage, such as `monitoring` or `proactive` usage that Claude initiated, belongs to no single user and has a null ID. Usage outside Claude Tag is null too. The ID shown is Slack's (like `U0123ABCDEF`) and differs from a claude.ai user ID. It appears as `claude_tag_user_id`, only when grouped by that name, in the legacy `GET /v1/organizations/analytics/user_usage_report` endpoint for Claude Enterprise, which requires `read:analytics`. Pairing it with the `rbac_group_ids[]` filter or with `group_by[]=rbac_group_id` is not allowed.